A Claude Desktop migration from a cloud provider to Claude Enterprise can reach `complete` while leaving items behind. A plugin may fail to install, local MCP servers may wait for **Settings > Privacy > Import**, or some memory may remain only in the cloud provider app's data, which is reported as `memory`. Version 4.16336.0 and later name such partly migrated steps in `history-import-status.json`, and a step stays listed even after the user imports the leftovers. Where an earlier release began the migration without tracking this, the value is `null`. The field is `gaps`.